**Does Haiku 5.5 do extended thinking, and can I cap it with a token budget?**

Yes to thinking, no to the budget. Claude Haiku 5.5 supports adaptive thinking only. Adaptive thinking is the Claude API mode written as `thinking={"type": "adaptive"}`, and it takes no fixed token count. On Haiku 5.5 it is on by default, so you don't need to enable it. The older `budget_tokens` parameter, which set a fixed allowance of thinking tokens, isn't accepted: including it in a request to Claude Haiku 5.5 returns a 400. If you are porting code written for an older model, remove `budget_tokens` before pointing it at Haiku 5.5.